**Access to Claude Opus 5.6 in the GovCloud (US) environment**

Claude Opus 5.6 on Amazon Bedrock has its own terms in AWS GovCloud (US). It is offered there with zero data retention and in no other way, and the customers who can get it are those eligible for Enterprise Frontier Safeguards. Eligibility is the condition; setting up Enterprise Frontier Safeguards is not a step toward this access. Your AWS account team can tell you whether your account may use the model in GovCloud (US).